**Q: A teammate's pull request has `max_tokens:` and `output_config:` in our PHP call to Claude, plus a TODO to find a model constant. What should I flag?**

Flag the argument names. In the Claude PHP SDK, `messages->create()` takes camelCase named arguments, so they should read `maxTokens: 1024` and `outputConfig:`. The TODO can go, since a string such as `'claude-opus-5-6'` (Claude Opus 5.6) works for the model.

For structured outputs with a raw schema, meaning a plain JSON schema that the reply must follow, check that two classes are imported: `Anthropic\Messages\OutputConfig` and `Anthropic\Messages\JSONOutputFormat`. `JSON` is fully capitalized in that second name.

```php
use Anthropic\Messages\OutputConfig;
use Anthropic\Messages\JSONOutputFormat;

$client = new Client();

$message = $client->messages->create(
    maxTokens: 1024,
    messages: [['role' => 'user', 'content' => 'Which city is mentioned here? "Meet me in Lisbon."']],
    model: 'claude-opus-5-6',
    outputConfig: OutputConfig::with(format: JSONOutputFormat::with(schema: [
        'type' => 'object',
        'properties' => ['city' => ['type' => 'string']],
        'required' => ['city'],
        'additionalProperties' => false,
    ])),
);
```